**Tokenless retry after a Claude refusal**

A tokenless retry is your own resend of a refused Claude API request without a fallback credit token. It may target any model, whether or not that model is a permitted fallback of the one you requested. Earlier `thinking` and `redacted_thinking` blocks are optional in it: leave them in or take them out. Leaving them in is the right choice when the new model can read them, and some models can read the blocks of Claude Haiku 5.5, for example.